**Q: I thought every tool call came straight from the model. What's the `caller` field on `tool_use` for, then?**

A server-side tool can generate a tool invocation too, and `caller` records the origin. In the Claude Messages API, this optional field of a `tool_use` block has three variants:

```json
{"type": "direct"}
```

```json
{"type": "code_execution_20250825", "tool_id": "srvtoolu_abc123"}
```

```json
{"type": "code_execution_20260120", "tool_id": "<tool id>"}
```

The first, `DirectCaller`, is an invocation directly from the model and has no other fields. The second, `ServerToolCaller`, is an invocation generated by a server-side tool, and its `tool_id` matches `^srvtoolu_[a-zA-Z0-9_]+$`. The third, `ServerToolCaller20260120`, uses `type: "code_execution_20260120"` and also carries a `tool_id` string. Code that switches on `caller.type` should cover all three values and the case where `caller` is absent.